A community manager checks how Claude takes part in one of her Slack channels and finds the value null. She wonders what Claude does now, and whether she could return to null after picking something.

The setting is `reply_mode`, returned for each Claude Tag channel under `items.settings` by the `anthropic_beta_claude_tag_slack_channels` data source of the Anthropic Terraform provider. Its options are `always_awake`, `automatic`, `mention_only` and `thread`.

Only a channel stores a reply mode, and no settings level passes one on, so it is always null on a workspace. Null on a channel means the channel stores none yet. Claude then follows the reply mode chosen in Slack, if one was, and otherwise `automatic`.

The answer to her second question is no. A stored reply mode can be changed to another option, but it can never be cleared.